Temporary Ban is level 3 of the four enforcement levels in the Code of Conduct of anthropics/claude-tag-plugins. It is meant for a serious violation of community standards, including sustained inappropriate behavior. For a specified period of time, the person is banned from any sort of interaction or public communication with the community. During that period no public or private interaction with the people involved is allowed, including unsolicited interaction with those enforcing the Code. Violating these terms may lead to a permanent ban.